**Annotated Quotations: Four Customers on Claude's AWS API Options**

Anthropic's Claude on AWS page quotes customers of its two Claude API options on Amazon Web Services. Each statement below is the speaker's own claim.

**On Claude Platform on AWS**

"It has delivered consistent performance on uptime, latency, and throughput." The speaker is Tomas Oliva, AI Platform Engineer, describing OpenRouter's use of the service. He also said that OpenRouter and its users get direct access to the newest features of the native Claude API, and that access is controlled with the same AWS IAM (Identity and Access Management) credentials OpenRouter uses for other AWS services.

"We get full feature parity and day-one access to new model capabilities." Avinash Vishwakarma, a Chief Architect, traced this to having the canonical Anthropic API with AWS serving as the access layer. He called support one of the best parts and said it felt like one team across both companies.

**On Claude on Amazon Bedrock**

"An important part of our AI strategy." Jeff Reihl, an Executive VP and CTO, used these words for Claude on Amazon Bedrock. His company chose it because legal use cases require high-quality technical analysis, long context windows for processing detailed documents, and fast outputs.

"This has reduced our production costs already by 80% in tested markets." Chris Whyde, a Senior VP of Engineering and Data Science, was referring to personalized travel itineraries that Claude built rapidly by extracting geospatial data from his company's content libraries. He said the same work would otherwise take his team days. The 80% figure applies to tested markets.